`ant profile activate default` restores the `default` profile in the `ant` CLI once admin work on a Claude Console organization ends, assuming `default` was active before the `org:admin` sign-in. This step applies when you have another profile to return to. It doesn't remove the admin profile's credential, which remains on disk. If your next admin session won't need that credential, log the profile out by name, which revokes its tokens on the server and deletes the credential:

```bash
ant profile activate default
ant auth logout --profile admin
```